**A user wants to go back three turns and ask something different. Can I just pass that older response ID as `previous_message_id`?**

No. A Claude message thread (beta, header `message-threads-2026-08-12`) is append-only, and each response `id` can be continued once. The response from three turns ago was already continued when the next turn was sent. Within a thread, `previous_message_id` should always be the latest response `id`. To edit an earlier message or branch from it, start a new thread: take your own copy of the conversation up to the point you want, add the changed message, and send it all with `system`, `tools` and `"thread": {"type": "create"}`. Continue from that new response's `id` afterward.